**Q: What does Claude Code do when a reply runs into the output token limit? And if I deny a subagent permission for something, is its task over?**

Claude Code 2.1.0 improved the handling of both situations. When a response is cut off because of the output token limit, Claude Code has Claude continue automatically instead of showing an error message. Subagents, which run through the Task tool, were improved in the same release to continue working after a permission denial. A denied request therefore leaves the subagent able to try alternative approaches to its task.